**The Claude SDK tool runner's loop, written as rules**

The tool runner is a beta helper in the Claude SDKs that calls the Messages API repeatedly and executes the tools Claude requests. Its behavior within one iteration can be stated as a short set of rules.

1. It sends whatever state it currently holds to the Messages API.
2. It yields the response message to your loop.
3. Your loop body executes, free to read the message and to alter the runner's state.
4. Once the body returns, the runner asks one question: did the message history change?

An unchanged history leads to one of two outcomes. A message with tool calls is appended along with the tool results, and another iteration begins. A message without tool calls ends the loop. A changed history makes the runner skip its own append and use your state exactly as you left it.

The changed-history branch is called taking over message history. Three needs justify it: throwing away a response to resend the turn, slipping in a follow-up message, and constructing a tool result by hand. You enter the branch by modifying the runner's messages inside the loop body, and each SDK has its own method for that. The cost is responsibility. That turn's assistant message and tool results aren't added for you, so you supply the assistant message and a tool result when the turn should count.

One more exit rule covers a rare case. On models later than Claude 5.5, a response that doesn't match your schema can stop with `schema_enforcement_failed`. The runner then leaves the loop unless your code changes the messages in that turn, and with a JSON output format it can raise a parse error instead. A retry means starting a new runner without the failed turn.